**Don't forward a remote system's reply as the opening answer**

An application submits a job to another system and gets back a long acknowledgment. Passing that text straight to Claude is the wrong move, since it comes from a source that the application doesn't control. The application writes a brief line of its own instead, stating that the job is still in progress and naming its ID. With async tools on the Claude Messages API, that line is the `content` of the call's first running result, the `tool_result` block marked `status: "running"`.